`BetaEnvironment` is the object that Create Environment (`POST /v1/environments`, beta) returns in the Claude API. It is one unified resource for cloud and self-hosted environments alike. Its `type` is always `"environment"` and its `id` has a form like `env_...`. It also contains `name`, `description` (null when unset), `metadata`, `config` and an optional `scope`. An excerpt of a response:

```json
{
  "id": "env_011CZkZ9X2dpNyB7HsEFoRfW",
  "type": "environment",
  "name": "python-data-analysis",
  "description": "Python environment with data-analysis packages.",
  "metadata": {},
  "scope": "organization"
}
```